To preserve an important decision for later readers, a document can carry a title and five sections. Status marks it Proposed, Accepted, Deprecated, or Superseded by another record. Context describes the situation and the forces at play, and Decision states the choice directly. Consequences covers positive effects, negative effects or accepted tradeoffs, and what the choice enables or prevents in the future. Alternatives Considered says what each other option was and why it was rejected. This is the Architecture Decision Record (ADR) format in the stakeholder-update skill of Anthropic's product-management plugin.